The "Ask Claude" intent and the Claude widget, two features of Claude for iOS on iOS 18 and above, both count toward the user's usage limit. Messages sent through the intent, which is reachable from Siri, Spotlight search, the Share menu and Shortcuts, are added to overall usage. Interactions started through the widget, which offers chat, microphone and camera buttons on the Home Screen or Today View, are counted too.